To resume a paused turn on the Claude API, a developer needs a model that supports it. The options are `claude-haiku-5-5`, `claude-sonnet-5`, `claude-sonnet-5-5`, `claude-sonnet-5-6`, `claude-opus-4-8`, `claude-opus-5`, `claude-opus-5-5`, `claude-opus-5-6`, `claude-mythos-5`, `claude-mythos-5-1`, `claude-mythos-5-2`, `claude-fable-5`, `claude-fable-5-1` and `claude-fable-5-2`. These fourteen IDs make up the supported model list of the beta feature called Resumable Messages, whose beta header is `resumption-2026-10-08`.